**`Marketplace "<name>" is already added from a different source`. How do I get past this and install the plugin?**

Decide which source you want. Claude Code shows this when `--marketplace <source>` on the install command fetches a marketplace (a plugin catalog) with the same name as one you added earlier from another source. It keeps the earlier one and doesn't install the plugin.

To stay with the marketplace you already added, install from it by name in a session:

```text
/plugin install <plugin>@<name>
```

To switch to the new source, remove the existing marketplace and then retry the install:

```text
/plugin marketplace remove <name>
```